**`Notification`**

`Notification` is a hook event available in both the Python and TypeScript versions of the Claude Agent SDK. A hook is a callback function that the SDK calls when an agent event occurs, and the trigger here is an agent status message. A typical callback for `Notification` sends agent status updates to Slack or PagerDuty.